**Does a Claude Code plugin have to run `npm install` itself?**

Not always. An author whose plugin depends on Node.js packages may be able to skip writing an install step, provided that users get the plugin from a marketplace and the dependencies are eligible. Under those conditions the packages are installed at the moment the plugin is cached, with no action from the author. Claude Code performs this automatic installation of Node.js package dependencies for marketplace-installed plugins.